**Q: I'm planning five or six Claude projects. Do I have to reconnect GitHub and reinstall the app for every single one?**

No. In Claude Projects (public beta on Pro, Max, Ultra, Team, and Enterprise plans), most GitHub setup happens once rather than per project. You connect your GitHub account to Claude one time. The Claude GitHub App is installed once per repository, or once for a whole GitHub organization if you give it all repositories.

Two situations bring you back to the setup steps: adding a repository that the Claude GitHub App doesn't cover yet, and adding a repository that belongs to a GitHub organization enforcing SSO. A new project that uses repositories already covered needs no repeat of the setup.